"Pre-configured dependencies only" is a constraint on Agent Skills that run through the Claude API. It means that a Skill, a package of instructions and optional scripts for Claude, can rely solely on packages already installed in the environment. The list of available packages is in the documentation for the code execution tool. A package missing from the environment stays missing, since new packages cannot be installed during execution.